Your application already runs a browser, and you want Claude to navigate, read and click in it. On the Claude API that takes one addition to the request's `tools`, without a beta header. Leave out `name`, because this client-side tool is declared by its type alone. The tool is called browser use, and the entry is:

```json
{"type": "browser_toolset_20260801"}
```

Managed Agents does not offer it. Supported models are Claude Opus 4.8 and later, Sonnet 5 and later, Haiku 5.5, plus the Fable and Mythos models.